**My plan was to poll the Compliance API really often and use that to block prompts that break our rules. Would that work, or am I holding the wrong tool?**

It is the wrong tool for blocking. The Compliance API acts after the fact, so it suits auditing what occurred, however frequently you poll. To stop a request before it reaches the model, use Inference hooks. With that Claude Enterprise feature, Anthropic sends each governed request (an inference request behind a user's conversation or session) to your organization's AI security server and waits for an allow or deny verdict. A denied request is rejected without the model receiving it.

Choose by goal: Inference hooks for prevention, the Compliance API for retrieving activity, chats, files, projects, session transcripts, and users afterward.